`CMA_INFERENCE__CREDENTIALS__ASSERTION__FORWARD_METADATA` is the environment variable for `inference.credentials.assertion.forward_metadata` on a self-hosted Claude Managed Agents server. The setting has no default and applies only with the `oauth_exchange` supplier. It names session metadata keys, and the server sends their values to the assertion callback, the HTTP endpoint that returns a signed assertion. The callback finds them under `session.metadata` in the request body. Since the API caller wrote those values, check them against your own records.